Dmitri runs an inventory MCP server whose clients only check in periodically for stock updates. He had to change a payload's shape under the same name, and he finds no subscriber list that he could notify.

In the MCP Events extension (SEP-3415, Final, created 2026-10-05), this is how poll delivery works: `events/poll` holds no server-side subscription, so there is nothing to terminate. A removal needs no extra signal, because a poll against a removed event name already returns `NotFound`.

For an in-place schema change, Dmitri has an optional technique. A cursor is the opaque, server-defined position that the client passes back on each poll. His server MAY mint cursors that encode a schema epoch and answer a stale one with the `Unsupported` error, whose `data` here is `{"feature": "payloadSchema", "reason": "schema_changed"}`. That forces rediscovery. Without it, poll clients pick up the change on their next `events/list`.